Felix lives in the terminal and wants Claude to take on several firmware tasks in the git checkout on his desktop machine, without all of them editing the same working files.

Projects in Claude Code (public beta on Pro, Max, Ultra, Team, and Enterprise plans) run each task as a thread, and Remote Control makes a local folder available to those threads. With Claude Code v2.1.302 or later, Felix runs this in the folder and leaves it running:

```bash
claude remote-control
```

Because the folder is a git repository, he can add a flag so that every thread there gets its own worktree instead of the folder itself:

```bash
claude remote-control --spawn worktree
```

A local thread stops if the command quits. On Team and Enterprise plans, an Owner must have turned Remote Control on for the organization.